**Setting categories in tres-settings-management**

The `tres-settings-management` skill in the TRES Finance plugin for Claude Code defines ten setting categories for vague requests. If a user says "show me the settings" without specifics, Claude is told to offer them with plain-language explanations. The categories are Cost Basis, Commit Pipeline, Internal Transfers, Pricing, ERP Integration, Dashboard & Features, Staking, Reconciliation, Reports and Platform Collection.